### Which Python SDK method takes an agent's tool list?

**Asked:** Never touched Claude Managed Agents before. In Python, where do the tools get passed, and how would I leave out the one that loads URLs?

**Answered:** Tools are part of the agent configuration, so you pass them when creating the agent with `client.beta.agents.create`. Claude Managed Agents is in beta. The call takes `name`, `model` and `tools`:

```python
agent = client.beta.agents.create(
    name="Refactoring Helper",
    model="claude-opus-5-6",
    tools=[
        {
            "type": "agent_toolset_20260401",
            "configs": [
                {"name": "web_fetch", "enabled": False},
            ],
        },
    ],
)
```

The `agent_toolset_20260401` entry enables the built-in toolset. Its `configs` list then switches off `web_fetch`, the tool that fetches content from a URL. This `claude-opus-5-6` agent keeps the other seven tools, including `web_search`.